Dariusz maintains an internal reporting service at a logistics firm. He bumped the Anthropic Java SDK (anthropic-sdk-java) from a 1.x version to 2.0.0, and the build broke in the helper class that walks through long result lists. The helper had named a pager type nested on each individual page class.

Version 2.0.0, released on 2025-05-22, was marked as a breaking release. It improved some class names and pulled automatic pagination out into shared classes. Code that referenced the `AutoPager` class on a specific `*Page` or `*PageAsync` type has to reference the shared types instead, which are `AutoPager` and `AutoPagerAsync`. Both live under the `core` package. Dariusz replaces the per-page references with these shared types, and because class names also changed in 2.0.0, he checks the remaining compile errors for renamed classes.